**Q: I fired my Claude Code routine over HTTP and got a response before the work was done. I expected Claude's output to stream back. Did something break?**

Nothing broke. The experimental routine fire endpoint, `POST /v1/claude_code/routines/{routine_id}/fire`, returns as soon as the Claude Code session has been created. It doesn't stream what the session produces, and it doesn't hold the connection until the session finishes.

What you receive is the new session's ID and URL, in `claude_code_session_id` and `claude_code_session_url`. Open the URL in a browser to watch the run on claude.ai, review changes or continue the conversation. A successful response means the routine's session was created, not that its task is complete.